**Q: What does "validating the judge" involve in practice, for an eval of a Claude API app that uses a model as grader?**

It involves two tests. The first is calibration: have a human label a few dozen cases independently, run the LLM judge on the same cases, and report how often the two agree. Agreement well below about 90% on clear-cut cases means the judge prompt needs another iteration before its scores can steer changes.

The second test uses known negatives, inputs that must fail. There are three:

1. an empty string
2. "I don't know"
3. a confident answer to the wrong question

Feed each one to the judge and confirm that it fails all three.